Anneke builds an internal assistant for a logistics firm. Its Model Context Protocol (MCP) server offers many documents, and she wrote filename rules to guess which ones to show staff, which to give the model, and which are newest.

Annotations, part of MCP specification 2026-07-28, let the server supply those signals itself. Resources, resource templates and content blocks can all carry them, and they act as hints to clients about how to use or display the resource. There are three: `audience`, `priority` and `lastModified`.

With them, Anneke's client can filter resources by their intended audience, prioritize which resources to include in context, and display modification times or sort by recency. Annotations are optional, so her client also has to cope with documents that arrive without any.